`slack_channel_enabled` is the error code the Claude Tag API returns when it refuses to remove a channel because Claude is on there. In Terraform, fix it by applying `enabled = false` before the removal. To learn whether Claude is on, read `settings.enabled` from the `anthropic_beta_claude_tag_slack_channel` data source with `include_inherited = true`, which returns the settings that apply after inheritance. The API is in beta for Claude Enterprise organizations only.